Developers who are building generative media (video, image and audio generation) into their apps, products, tools and pipelines are the intended users of one Claude marketplace plugin in particular. For them, it pairs guidance on integrating with Runway's API with tools for managing a Runway Dev account. That plugin is Runway Dev, and using it to reach project resources requires such an account.